**Oops: a debug flag made our Inference hooks responses enormous for an hour. Were users' requests denied during that time?**

They weren't denied, though they may have been blocked. An oversized response body is a webhook failure in Inference hooks (Claude Enterprise only); Anthropic reads at most 64 KiB of it. The other webhook failures are timeouts, unreachable endpoints, unparseable bodies and any non-200 status, redirects included. None of these is ever turned into a deny verdict. Your organization's failure handling setting determines the outcome instead: the affected request or file is either blocked or proceeds without inspection. Check which way that setting was configured to know what users experienced.